Committing staged changes from a script with Claude Code involves looking at the changes and then creating the commit. Looking needs no permission rule, since Claude can run `git diff --staged` as a read-only command. Only the commit has to be pre-approved:

```bash
claude -p "Look at my staged changes and create an appropriate commit" \
  --allowedTools "Bash(git commit *)"
```

Here `-p` makes the run non-interactive, and the single rule `Bash(git commit *)` is passed through `--allowedTools`.